**What behavior does Anthropic's Rust SDK project expect from participants?**

Five behaviors appear under "Expected behavior" in the Code of Conduct of the Anthropic SDK for Rust (the anthropics/anthropic-sdk-rust repository on GitHub):

1. Use welcoming and inclusive language.
2. Respect differing viewpoints and experiences.
3. Accept constructive criticism gracefully.
4. Focus on what is best for the community and the project.
5. Show empathy toward other community members.

In practice, a contributor whose pull request draws constructive criticism is expected to take it gracefully, and the reviewer is expected to use welcoming language and show empathy in return.